**Quick checklist, please: before I write any execution code, what should I get right about how Claude sees my tools in the Claude API?**

Three practices cover presentation:

1. **Detailed descriptions.** Claude relies heavily on a tool's description to understand when to use it and how, so spell both out.
2. **Specific names.** `get_current_weather` is a better tool name than `weather`.
3. **A limited, focused set.** Too many tools can confuse the model, so offer only the ones that the task needs.

All three are settled in the definitions you send, where each tool has a `name`, a `description` and an `input_schema` (the JSON Schema for its inputs). Input validation and error handling are separate practices that apply later, when your code runs a tool.